No separate lookup is needed to drop repeated events while tailing a Claude Managed Agents session in Java. A single statement at the top of the live loop remembers unfamiliar ids and jumps past familiar ones. It relies on the boolean result of adding the id to `seenEventIds`, the `HashSet<String>` loaded from the session's history:

```java
Optional<Map<String, JsonValue>> obj = event._json().orElseThrow().asObject();
if (!seenEventIds.add(obj.orElseThrow().get("id").asStringOrThrow())) continue;
```

In this Anthropic Java SDK pattern (beta API), `event` is an item from the session's live stream and `obj` is its raw JSON viewed as a map.